A backend developer at a logistics startup is reading through the code of a Rust library that her team uses to call the Claude API. She spots what looks like a flaw that an attacker could exploit, and her first instinct is to file it in the repository's issue tracker, where she posts ordinary bugs.

The library is the Anthropic SDK for Rust, whose home is the GitHub repository anthropics/anthropic-sdk-rust. Its security policy, kept in the file SECURITY.md, asks anyone who discovers a security vulnerability in the project to report it responsibly, and it says plainly: "Do not open a public GitHub issue." The repository's README does invite suggestions, bug reports and feature requests as issues, but a vulnerability takes a different path. She should send it by email to security@anthropic.com or through Anthropic's HackerOne submission form.